**Q: I'm new to all this, and I've been asked to look into bringing Claude to our finance group. I assumed we'd be on our own figuring out setup and teaching everyone. Is any human help part of the package?**

With Claude for Financial Services, you would not be on your own. The offering includes expert implementation support, and it is delivered in three ways: tailored onboarding, training, and best practices. That support sits alongside the offering's other two parts, which are financial data connections and specialized Skills for institutional-grade analysis and frameworks, such as financial analysis or valuation.